Who needs to reach your tools decides where an MCP server should run. If nobody but you will use them, Claude Code can launch the server on your own machine, which is called running it locally. If people on other computers must connect, whether through Claude Code or through the Claude app, the MCP server has to be available at a public URL, because a local server is limited to the person whose computer it runs on.